**I'm summarizing our verification results for my team. Is "all access was recorded and verified" fair wording?**

That overstates it. The Access Transparency transparency log (beta) provides tamper evidence. A passing verification proves only that what Anthropic committed to the log has not changed since. It does not prove that every access was recorded, and it does not prove that a recorded event accurately describes the access. The log also leaves two things as they were: what Access Transparency covers, and when events arrive. A more accurate line for your summary would be: "The events committed to our log have not been removed or altered since the checkpoint we saved."